**`chunk_by_char` (Python)**

`chunk_by_char` is the character-based chunking function in the Claude Academy course "Claude with Amazon Bedrock". It cuts text into pieces for RAG (Retrieval Augmented Generation), defaulting to `chunk_size=150` and `chunk_overlap=20`. While `start_idx < len(text)`, it appends a slice ending at `end_idx`, then moves `start_idx` to `end_idx - chunk_overlap`, or to `len(text)` once the end is reached.

```python
def chunk_by_char(text, chunk_size=150, chunk_overlap=20):
    chunks = []
    start_idx = 0

    while start_idx < len(text):
        end_idx = min(start_idx + chunk_size, len(text))
        chunk_text = text[start_idx:end_idx]
        chunks.append(chunk_text)

        start_idx = (
            end_idx - chunk_overlap if end_idx < len(text) else len(text)
        )

    return chunks
```